**Supported models for Claude Managed Agents**

Claude Managed Agents, a beta feature, works with twenty models. Their IDs are:

- `claude-fable-5-2`
- `claude-mythos-5-2`
- `claude-fable-5-1`
- `claude-mythos-5-1`
- `claude-fable-5`
- `claude-mythos-5`
- `claude-mythos-preview`
- `claude-opus-5-6`
- `claude-opus-5-5`
- `claude-opus-5`
- `claude-sonnet-5-6`
- `claude-sonnet-5-5`
- `claude-sonnet-5`
- `claude-haiku-5-5`
- `claude-haiku-4-5-20251001`
- `claude-opus-4-8`
- `claude-opus-4-7`
- `claude-opus-4-6`
- `claude-sonnet-4-6`
- `claude-opus-4-5-20251101`

Two of these IDs end in a date suffix: `claude-haiku-4-5-20251001` and `claude-opus-4-5-20251101`. The other eighteen have none.